# Worked example: tidying `~/.claude/` by hand

Mara has used Claude Code for a long time and wants to clear out clutter in `~/.claude/`. Manual deletion of application-data paths is allowed, so she sorts what she finds by what each deletion costs.

She starts with what must stay. `~/.claude.json`, `~/.claude/settings.json`, and `~/.claude/plugins/` contain her account details, preferences, and installed plugins. The state files to keep are also off limits: `.credentials.json` for login credentials, `agent-memory/` for subagent memory, and `jobs/` and `daemon/` for background session state.

Next come four legacy directories that current Claude Code versions no longer write. Removing them costs nothing:

```bash
rm -rf ~/.claude/todos ~/.claude/statsig ~/.claude/logs ~/.claude/image-cache
```

She also removes three directories whose loss affects nothing user-facing:

```bash
rm -rf ~/.claude/debug ~/.claude/plans ~/.claude/shell-snapshots
```

The cached files would come back. Claude Code refreshes `cache/changelog.md` in the background and `policy-limits.json` automatically. `remote-settings.json`, the cached copy of her organization's server-managed settings, is fetched again the next time Claude Code starts.

Two items need a decision. `~/.claude/stats-cache.json` supplies the historical totals that `/usage` displays, and Mara likes having them, so she leaves the file. `~/.claude/usage-data/` holds her past `/insights` reports together with the cached analysis data they were built from. She no longer reads those reports and accepts losing both:

```bash
rm -rf ~/.claude/usage-data
```